**Spending fewer output tokens on pages Claude Code publishes**

To keep token use down when asking Claude Code for a published page, have it summarize a big dataset instead of including every row, skip unneeded interactive controls, and build diagrams with SVG or with HTML and CSS in place of embedded raster images. These steps help because data-URI images, above all, along with control JavaScript and inline CSS, make a styled page costlier than plain terminal output with identical content. Such pages are Claude Code artifacts, and producing one consumes output tokens just as an ordinary reply does.